**Q: Commands in Claude for Microsoft 365 Install?**

The plugin, which provisions direct cloud access for the Claude Office add-in, lists six commands in the Claude marketplace:

- `/access-policies` builds the `access_policies` value for allowing or denying add-in features.
- `/bootstrap` builds the bootstrap endpoint.
- `/consent` gives Azure admin consent URLs.
- `/debug` diagnoses deployment issues.
- `/entra-app` appears in the list by name only.
- `/export-data` exports a copy of a user's add-in chat history, skills, MCP registrations and settings before a machine is rebuilt.

Five of the six come with a short description on the listing, and `/entra-app` is the one without.